`POST https://api.zoom.us/v2/chat/users/me/messages` is the Zoom Team Chat API endpoint that sends a message as a user. The Zoom plugin's `build-zoom-team-chat-app` skill, in Anthropic's knowledge-work-plugins repository, lists the scopes `chat_message:write` and `chat_channel:read` for this API. Its example sends a message to a channel, with `accessToken` holding a token obtained through User OAuth:

```javascript
const response = await fetch('https://api.zoom.us/v2/chat/users/me/messages', {
  method: 'POST',
  headers: {
    'Authorization': `Bearer ${accessToken}`,
    'Content-Type': 'application/json'
  },
  body: JSON.stringify({
    message: 'Hello from CI/CD pipeline!',
    to_channel: 'CHANNEL_ID'
  })
});
```